Among the components of the Beauty Salon CRM by MakeBox plugin for Claude, account-and-setup answers questions about what the plugin needs in order to work. Three things are named: the MakeBox account, that account's plan and a CRM. The component is meant for cases such as a person who has no GoHighLevel or no CRM yet, or one who asks how to start or how to connect a location.